**LLM assertion (Claude Cookbook content moderation pipeline)**

An LLM assertion is a model-judged field that the policy compiler manufactures in the Claude Cookbook guide "Content policy enforcement with Claude". It covers clauses that can't reduce to comparisons over extractable facts. The compiler adds a `derived_fields` entry with `type` set to ["boolean", "null"], a `judge` instruction phrased as a precise yes/no question, and `source_policy`. Rules reference the entry like any other field.

```json
"derived_fields": {
  "depicted_person_apparent_under_25": {
    "type": ["boolean", "null"],
    "judge": "True if any person depicted appears to be under 25. Null if no people or indeterminate.",
    "source_policy": "1.1"
  }
}
```